A beekeeping co-op's Ruby app keeps its own notebook of everything an agent has said about hive inspections, because the developer assumed that past activity could not be fetched. The app also needs to follow new activity and pass along members' follow-up questions.

All three needs are met by one namespace in the Anthropic Ruby SDK for Claude Managed Agents: `client.beta.sessions.events`. Each of its methods takes the session ID. `stream_events` opens the live server-sent events (SSE) stream, `list` returns past events and is paged with `auto_paging_each`, and `send_` posts events to the session.

```ruby
stream = client.beta.sessions.events.stream_events(session.id)

client.beta.sessions.events.list(session.id).auto_paging_each do |event|
  puts "#{event.type}: #{event.id}"
end

client.beta.sessions.events.send_(
  session.id,
  events: [{
    type: "user.message",
    content: [{type: "text", text: "Which hives need a second visit?"}]
  }]
)
```

Since the live stream shows only what happens after it opens, `list` is the call for earlier activity.